**Q: We're going with Custom UI for our Zoom Windows app. A coworker told me that means we lose breakout rooms, since those are a Default UI thing. True?**

No, your coworker is mistaken. According to the breakout rooms guide in the partner-built Zoom plugin (in Anthropic's `knowledge-work-plugins` repository), breakout room functionality in the Zoom Windows Meeting SDK works with "both Default UI and Custom UI." Choosing Custom UI does not rule the feature out.

What governs a user's abilities in breakout rooms, as that guide describes it, is the set of roles the user holds. Five roles exist, named Data, Admin, Creator, Assistant and Attendee, and each has its own SDK interface.